**Replaced `refresh_token` values and connection-wide revocation**

A replaced `refresh_token` is one that an app already sent in a refresh and that a newly issued token has superseded. In Claude Platform OAuth (beta), sending such a token again more than 30 seconds later revokes the tokens of the `billing:attribution` connection it belongs to. The revocation reaches all of them, including the current access token.